An `allowed_modes` result without `none` is a stop signal during zero data retention (ZDR) setup on Amazon Bedrock. The value comes from the `bedrock-mantle` request that checks a model's effective and allowed retention modes. When `none` is absent for a model you use, keep the account's retention mode exactly as it is and contact your Anthropic account team. Don't send the `none` change on either endpoint, since that mode makes Bedrock block any model that would store requests or responses.